An employee whose employer holds rights to the intellectual property they create, Contributions included, has three routes when contributing to the Anthropic SDK for Rust. They can represent that the employer permitted contributing on its behalf, that it waived its rights for those Contributions, or that it executed a separate Corporate Contributor License Agreement with Anthropic, PBC. Every Contributor also represents being legally entitled to grant the license. These representations make up section 4, Legal Entitlement, of the Individual Contributor License Agreement v2.2.